`next_page` is the response value that supplies the following request's `page` token on the directory, project, and session endpoints of the Claude Platform Compliance API. Pass it along unchanged. The stopping signal depends on the endpoint: finish when `has_more` is `false`, except on the session endpoints, which return no `has_more`. There, pagination is complete when `next_page` is `null`.